In a large repository, a mobile engineer keeps his team's skills under `apps/mobile/.claude/skills`. He opens a Code session in Claude Desktop at the repository root, asks Claude to work on the mobile app, and finds that those skills never load. Claude Code's sandbox is on.

This behavior came with Claude Desktop v4.23118.1 (2026-11-09), which changed Code sessions so that skills in a subfolder's `.claude/skills` folder no longer load during a session when Claude Code's sandbox is on. The skill files themselves are fine. What matters is the folder where the session begins. To use the skills, he starts the session in that subfolder, `apps/mobile`, instead of at the repository root.